**Staying up through a database failover**

Each time the managed database fails over to another node, developers at Marcus's fintech startup lose Claude Code for a few minutes. Their Claude apps gateway replicas report not-ready as soon as Postgres is unreachable, and traffic stops reaching them.

The readiness grace period fits this short outage. Marcus sets `store.readiness_grace_seconds` to longer than the failover takes, for example `300`. The `/readyz` readiness probe then keeps reporting ready for up to that long after the store stops answering, so signed-in developers keep working. The setting requires Claude Code v2.1.282 or later on the gateway server.

He resists picking a very large number. With spend limits on and the default fail-open behavior, requests through a replica that stays ready are unmetered until Postgres recovers. Marcus keeps the value as low as covers his failover.